# Struct tags in the Claude Go SDK tool runner: questions and answers

The tool runner is a beta feature of the Claude SDKs that runs your tools when Claude calls them. In Go, a tool's parameters are described with struct tags.

**Do I write the JSON schema by hand?**
No. You pass a handler function whose input type is a struct carrying `jsonschema:` tags. The SDK reflects on that struct and generates the tool's input schema from it.

**Which function receives the handler?**
`toolrunner.NewBetaToolFromJSONSchema(name, description, handler)`, imported from `github.com/anthropics/anthropic-sdk-go/v2/toolrunner`. It hands back two values, the tool and an error, so check the error before using the tool.

**What can the tags express?**
The `json:"..."` tag names the field. The `jsonschema` tag can mark it as required, list allowed values and describe it, as in `jsonschema:"enum=celsius,enum=fahrenheit,description=Temperature unit"`.

**Must a description live inside the `jsonschema` tag?**
It can also have a tag of its own:

```go
Location string `json:"location" jsonschema:"required" jsonschema_description:"The city and state, for example, San Francisco, CA"`
```

**What does the output look like?**
Take this struct:

```go
type CalculateSumInput struct {
	A int `json:"a" jsonschema:"required,description=First number"`
	B int `json:"b" jsonschema:"required,description=Second number"`
}
```

Its `input_schema` comes out as:

```json
{
  "type": "object",
  "properties": {
    "a": { "type": "integer", "description": "First number" },
    "b": { "type": "integer", "description": "Second number" }
  },
  "required": ["a", "b"]
}
```

The property keys are the lowercase names from the `json` tags rather than the Go field names `A` and `B`. The `int` fields have become `"integer"`, and both `required` markers are collected into one array.